**`BetaToolRunner` and the overwrite pattern**

`BetaToolRunner`, the beta class in Anthropic's Java SDK that runs tools for Claude and yields `BetaMessage` objects, comes without an equivalent of Python's `until_done()`. Java code therefore loops until the runner is exhausted and assigns each message to the same variable. Whatever remains in that variable afterward is Claude's final message. Below, `runner` is a `BetaToolRunner`.

```java
BetaMessage finalMessage = null;
for (BetaMessage message : runner) {
    finalMessage = message;
}
```